**List Work Items, Get Work Item and Update Work Item**

`GET /v1/environments/{environment_id}/work` lists the work items in an environment, per the Claude API beta reference. `GET /v1/environments/{environment_id}/work/{work_id}` retrieves detailed information about a specific work item. `POST /v1/environments/{environment_id}/work/{work_id}` updates work item metadata with merge semantics.

```
GET  /v1/environments/{environment_id}/work
GET  /v1/environments/{environment_id}/work/{work_id}
POST /v1/environments/{environment_id}/work/{work_id}
```